**I've built several Zoom integrations. My understanding is that the `/build-zoom-meeting-app` skill treats the Zoom REST API as something to add for specific jobs and not by default. Correct?**

Correct. The fourth step of the `/build-zoom-meeting-app` workflow, a skill in the partner-built Zoom plugin for Claude in anthropics/knowledge-work-plugins, reads: "Add REST API only for meeting creation, resource management, or reporting." Those three jobs are the only ones for which the skill tells Claude to bring in the REST API. An app that creates its own meetings qualifies under the first. An app that only joins existing Zoom meetings through the Meeting SDK, with no resource management or reporting, meets none of the three.